A blended latency number is a single figure computed across different kinds of Claude API traffic, and it misleads. When a codebase contains more than one kind, for instance an interactive path alongside a nightly job, each is profiled by itself, has its candidate changes ranked by itself and is reported by itself. An application with only one kind of traffic needs no such split.